**`structuredContent` in the `roll_dice` result**

`structuredContent` is the object that the quickstart MCP App's dice UI draws from. A `tools/call` request to the `roll_dice` tool returns it alongside a `content` text block. Sending this body to the server's `/mcp` endpoint rolls four six-sided dice:

```json
{"jsonrpc":"2.0","id":5,"method":"tools/call","params":{"name":"roll_dice","arguments":{"sides":6,"count":4}}}
```

One possible reply, with rolls that vary per call, is:

```text
data: {"result":{"content":[{"type":"text","text":"Rolled 4d6: [1, 3, 1, 2] total=7"}],"structuredContent":{"sides":6,"count":4,"rolls":[1,3,1,2],"total":7}},"jsonrpc":"2.0","id":5}
```